**I'm new to the Claude for Manufacturing plugin. After I say "a machine went down," what do I actually get back from the breakdown-to-next-report skill?**

You receive the likely causes in ranked order, each with its evidence and a discriminating test, meaning the check that tells it apart from the other candidates. The cited maintenance history behind each cause comes with it. There is also a plain statement of what the sensor data showed, a PM plan adjustment drafted for the planner, and the structured downtime record that flows into the next production report. Two more pieces round it out: a required figures block listing counts with the queries that produced them, and the maintenance section of the Operations command-center page.